Swapping the start and end of a date window by mistake gets a 400 Bad Request when listing Claude Enterprise sessions from users' machines. So does sending the same instant on both sides if either side is `created_at.gt` or `created_at.lt`; matching values pass only with `created_at.gte` plus `created_at.lte`. The rule, that an upper bound comes after its lower bound, belongs to the `created_at` filters of `GET /v1/compliance/apps/sessions/local` in the Compliance API.